**When the Compliance API's Security posture endpoint and our SIEM disagree, a colleague wants to write a synthetic activity into the SIEM's event table so the join works. Good idea?**

No, use a placeholder and store it separately. The daily Security posture check compares the attestation activities that your security information and event management (SIEM) store collected from the Activity Feed with the endpoint's current results. Each side can lack something: the feed can deliver late and does not record every change, and the endpoint keeps no history. A placeholder is the record that stands in for whatever one of the two lacks. Keep placeholders apart from your stored activities, for example in a table of their own.